A brand manager at a photo-book printing service asks the developer which rules cover showing Claude's name and logo on two screens: the login page and the page where a studio connects its Claude organization for billing. Claude Platform OAuth ties each Claude button to its own terms. For the sign-in button, used for signing in with Claude, the Linked Identity Terms at anthropic.com/legal/linked-identity-terms say how the Claude name and logo may be used. For the Linked billing button, labeled "Link your Claude organization", the Linked Billing Beta Terms at anthropic.com/legal/linked-billing-terms say so. Since the service shows both buttons, the developer forwards both links, each matched to its screen. Claude Platform OAuth is prerelease software in beta: its endpoints, parameters and behavior can change, and it might not be suitable for production use.